**Q: I set `ignore = all` for a submodule in `.gitmodules`, but the Stop hook on our Claude Code runners keeps prompting Claude after it commits inside that submodule. Is that a bug?**

A: It's expected. `stop-hook-nudge.sh`, the reference Stop hook script for Claude Code self-hosted environments (public beta on Team and Enterprise plans), prompts Claude to commit and push before a session ends. For submodules, it checks which commit each one is on and doesn't look at the files inside. When a submodule has a new commit, Claude is prompted until the parent repository records that commit, and `ignore = all` in `.gitmodules` doesn't change this. The hook prompts at most once per turn. The prompts about that submodule commit end once the parent repository records it.